Nothing looks broken to Marcus. The default branch is protected, the status report on each pull request shows no skipped files, and still his team's security rules never shape the automated review.

The cause is one capital letter. Claude Code's Code Review reads instructions from the root `REVIEW.md`, where a line holding only `@` and a file name includes that file. His line reads:

```markdown
@Review-security.md
```

The file beside `REVIEW.md` is named `review-security.md`. Code Review requires the name to match exactly, including case, and the name can't contain spaces. A line whose name matches no file beside `REVIEW.md` stays as plain text, and the check run, where Code Review reports on the pull request, doesn't list it as a skipped include. Marcus corrects the line to `@review-security.md`, and he renames `api rules.md` to `api-rules.md` before including it.